Fatima's team at a telecom supplier has long deployed a file that tells each developer's terminal which cloud provider to call, in which region, and which models to offer. She wants that file gone and needs to know where each value lands.

In the Enterprise Admin Console, these Claude Code managed settings belong on the **Connection** page. Fatima checks that the page has the provider, the region, the project or resource, the base URL, and any custom request headers.

Her `availableModels` setting becomes the **Model list** on the same page. The value of her default `model` setting goes first in that list.

Fields on the **Desktop 3P** pages also apply to Claude Desktop, so she confirms that each value works there. She removes the file from computers only after turning on sign-in from Claude Code.